**Where to learn to build your own financial skills**

After generating documents with Claude's Excel, PowerPoint and PDF Skills, a developer may want skills specialized for their own financial work, templates specific to their company, or more advanced automation. The Claude Cookbook's Skills series from October 2025 addresses all three goals in the notebook that follows its financial applications notebook. That follow-up is the third in the series and is titled "Custom Skills Development".